The Model Context Protocol (MCP) roadmap shows the project's current focus, and consulting it is the first step in proposing a protocol change. An author checks whether the idea fits that focus. The check has a practical effect on review: a Specification Enhancement Proposal (SEP), the form that MCP protocol changes take, gets expedited review when it falls within the roadmap's priority areas.